**`log-external-gateway.zoom.us` and CORS errors**

`log-external-gateway.zoom.us` is the host that appears in CORS (cross-origin resource sharing) errors tied to Zoom telemetry in a Video SDK web app's console. The Zoom plugin's Video SDK web troubleshooting guide attributes the errors to COOP/COEP headers, meaning `Cross-Origin-Opener-Policy` and `Cross-Origin-Embedder-Policy`, blocking that telemetry. It rates the impact as none: the errors are harmless, the SDK works fine, and the advice is to ignore them.